**The authorization URL in the Zoom plugin's OAuth state example**

The Zoom plugin's OAuth state example builds its authorization URL from `https://zoom.us/oauth/authorize`. It sets four query parameters: `response_type` with the value `code`, `client_id` from `process.env.ZOOM_CLIENT_ID`, `redirect_uri` from `process.env.ZOOM_REDIRECT_URL`, and `state`, the random value that protects against Cross-Site Request Forgery (CSRF). The route then redirects the user to the finished URL. The Zoom plugin is a partner-built Claude plugin in anthropics/knowledge-work-plugins.

```javascript
const authURL = new URL('https://zoom.us/oauth/authorize');
authURL.searchParams.set('response_type', 'code');
authURL.searchParams.set('client_id', process.env.ZOOM_CLIENT_ID);
authURL.searchParams.set('redirect_uri', process.env.ZOOM_REDIRECT_URL);
authURL.searchParams.set('state', state); // Include state

res.redirect(authURL.toString());
```